**An edited Argo CD Application that hasn't gone live**

A solar installer's IT team manages its Claude Enterprise MCP tunnel with Argo CD, so that planners can pull site surveys into Claude. A developer changed a value in the Argo CD Application this morning and is still waiting for the running tunnel to pick it up.

Applying a change with Argo CD takes three steps, and she has done only the first:

1. Edit the values in the Application.
2. Start a manual sync.
3. Watch the rollout.

The third step uses two commands in order, shown with the default name `mcp-tunnel`:

```bash
kubectl -n mcp-tunnel rollout status deployment/mcp-tunnel
kubectl -n mcp-tunnel get pods -l app.kubernetes.io/component=gateway
```

When the edit is a move to a new release, one more condition applies to step 1. The chart is set in the Application only after the checks in the upgrade procedure pass.